The vetting server at a moving company is back up after crashing repeatedly, yet its access log shows none of the staff's prompts, and the sales staff still can't get answers from Claude. The developer suspects a firewall.

The likelier cause is the circuit breaker in Inference hooks, the Claude Enterprise feature that sends prompts to a company's AI security server for a verdict. Sustained failures on that server trip the breaker. From then on, the server isn't contacted for inspected requests, and the organization's **Failure handling** choice is applied to each one. This company selected **Block the request**, so its users stay blocked until the breaker resets.

She can check whether **Endpoint status** reads Tripped on the Inference hooks settings page. With the server fixed, an Owner or Primary owner turns **Enforce verdicts** back on to reset the breaker.